"Time," in Anthropic's Claude Opus 5.5 elapsed-time measurements, means wall-clock duration for one attempt: it opens with the first request and closes when the last request by any agent ends, counting tool runs in between. For a typical-task number, each task's ratio between two configurations is computed and the median over tasks is reported. Minutes aren't given, because the evaluation harness's tools determine part of the duration and a developer's tools will be faster or slower.